Yesterday a structural biologist's database lookups worked in a private chat with Claude. Today she runs similar code on the lab's cluster, which she connected to Claude, and the site behaves as though she never supplied her key.

This follows from where Claude Science applies saved credentials. An API key saved for a site that a Claude Science plugin uses goes only to code that runs in the cloud, in her own chats that aren't shared. Code on her own compute, such as a connected server, lab machine, or cluster, doesn't get the key. Code in the new version of projects (beta) doesn't get it either. To have Claude use the saved key, she runs the lookup as cloud code in one of her own unshared chats, outside the new version of projects.